**A catalog add is refused because settings already claim its name**

Yuki, a QA lead, tries to register a mirror of her team's add-on catalog in Claude Code. The attempt is rejected, and the mirror appears nowhere afterward:

```text
Cannot add marketplace "<name>": its source doesn't match its extraKnownMarketplaces entry in user or managed settings
```

A marketplace is a catalog that Claude Code installs plugins from, and its `marketplace.json` gives it a `name`. `extraKnownMarketplaces` is the setting that declares marketplaces and their sources. The mirror's `name` already has an entry there, in Yuki's user settings or in managed settings, and that entry lists a different source from the one she gave. Claude Code therefore refuses the add and registers nothing.

Yuki can use the declared source, or edit or remove the entry, which means asking her administrator if managed settings declare it. Versions before v2.1.287 worded this error differently.